**Q: If a Research Desk filing analyst can't confirm a figure, my understanding is that it should flag the gap instead of stating it flatly. Correct?**

Correct. "Honest uncertainty" is the fifth criterion of the filing-analysis rubric in the Research Desk, the workshop sample code in Anthropic's anthropics/cwc-workshops repository that reads SEC filings with one analyst agent per ticker. The rubric's wording is that "anything the agent could not verify is reflected in `data_caveats` or `confidence`, rather than presented as fact." Either field can carry the doubt: the analyst can record the unverified item in `data_caveats`, or reflect it in `confidence`. Presenting an unverified claim as established fact fails the criterion, which is graded independently of the rubric's other four.